**Audience questions after a meetup talk on Claude Fable 5**

*You mentioned safety testing. Where can I read about it?*

Open the system card, which is Anthropic's document of safety evaluations and deployment decisions for the model. Anyone who wants to review how Claude Fable 5 was evaluated, or what was decided about deploying it, starts there. The same goes for Claude Mythos 5.

*Why would Claude Mythos 5 be in there?*

The two models have one joint system card. Claude Mythos 5 shares the specifications and pricing of Claude Fable 5, but it is offered separately for defensive cybersecurity workflows. Only organizations verified through Anthropic's verification programs, such as the Cyber Verification Program, can use it.

*What is the link? I expected it among the developer pages.*

It lives on anthropic.com, not on platform.claude.com. The address is https://www.anthropic.com/claude-fable-5-mythos-5-system-card.

*I use Claude Fable 5 on claude.ai. Can I see the instructions it runs with there?*

Yes. Those instructions are the system prompt, and the one that Claude Fable 5 uses on claude.ai and in the Claude apps is published in the Claude Platform release notes. Go to https://platform.claude.com/docs/en/release-notes/system-prompts/overview#claude-fable-5. Despite the similar name, it is a different document from the system card.

*Your slide showed `claude-fable-5`, and you also said "alias" and "pinned snapshot". How do those relate?*

`claude-fable-5` is the model ID of Claude Fable 5 on the Claude API. How model IDs, aliases and pinned snapshots work, and how they differ, is explained on the page "Model IDs and versioning". Its address is https://platform.claude.com/docs/en/about-claude/models/model-ids-and-versions.